# How Praxis AI moved to Claude: a sequence of events

Praxis AI, which builds AI digital twins of professors as virtual teaching assistants, described its adoption of Claude in an Anthropic case study. The stages below draw on that account and on CEO David James Clarke IV.

**Discovery.** Praxis came across Claude through the Amazon Web Services (AWS) Generative AI Accelerator program. The model was available through the Amazon Bedrock API.

**Testing.** The company tried different models. "Claude stood out for its ability to maintain context and provide nuanced, educational responses," Clarke said. The case study also calls it crucial for academic integrity that student information could be anonymized while support stayed personalized.

**The switch.** Praxis had developed an LLM switcher, a component that sets which large language model its product uses. Clarke recalled that "all we had to do was switch our default from OpenAI's GPT-4 to Claude 3.5 Sonnet and it worked like a charm."

**Growth.** Serving Claude from inside Praxis's own AWS infrastructure via Bedrock improved middleware performance, strengthened security, lowered costs and let the business scale faster, according to Clarke. He put that scaling at 15x usage in 6 months. The case study credits the growth to keeping all key services in the same AWS cloud instance, and it reports that class averages rose a full letter grade after digital twins were implemented.

**Later model launches.** Clarke said that when new Claude models come out, Praxis can switch to them in Bedrock with zero downtime. He called day-one access to Claude's latest capabilities invaluable in education, where improvements in AI directly affect student outcomes.